**Following up on last night's run**

Every night, a library's cataloging backend starts an agent session through the API, and one morning the results look odd. The maintainer's habit is to dig through his own application logs to piece together what happened.

He can open the session itself. The console on a self-hosted Claude Managed Agents server, the webpage served at the server's API address, isn't limited to sessions that were started in the browser. He selects **Sessions** in the sidebar and then selects the session.

His role limits what the list contains. Administrators see everything on the server. People with the `developer` or `user` role see only the sessions that they created under their own sign-in, and a session created with the server API key appears only to administrators.